When your system is set to one time zone and you want Claude Code's interface to display times in another, the key to set is `timeZone`. When the concern is the way times are written, such as a 24-hour or 12-hour clock, UTC, or a strftime pattern, the key is `timeFormat`. The user file `~/.claude/settings.json`, the project and local files, and managed settings all accept these two keys.